Anthropic Sandbox Runtime (srt) declares its `zod` dependency with the range `^3.25.0`, and the library imports `zod/v3`. That import path exists from zod 3.25 onward. Using it means srt keeps the v3 API even where a dependency tree resolves the `zod` package to version 4.